The disk on Ingrid's server is 95 percent full, and one log file accounts for most of it. Months ago she had sent the output of her Claude Code relay to that file so that it would be easy to search, and she assumed old lines would be cleared out.

She had used this setting of the self-hosted Agent Proxy:

```bash
export SELF_HOSTED_AGENT_PROXY_LOG_FILE=/var/log/agent-proxy/proxy.log
```

`SELF_HOSTED_AGENT_PROXY_LOG_FILE` takes an absolute path, and the Agent Proxy appends its log lines there in place of standard error. The variable has no default. The proxy doesn't rotate the file and doesn't cap its size, which is why it kept growing.

Rotation is Ingrid's job. She adds the path to a tool such as logrotate and uses the `copytruncate` option. A log file that the proxy can't use makes `claude self-hosted-agent-proxy run` exit with status 2.